**The sandbox is on in Claude Code, yet Claude asked to rerun a blocked command outside it. I assumed blocked meant blocked. Can I disable that?**

What you saw is the default. The sandbox, enabled with `/sandbox`, places an OS-level filesystem and network limit on Claude's shell commands on macOS, Linux and WSL2. When it blocks a command, Claude is allowed to request another attempt outside the sandbox, and that request is handled by the normal permission flow.

To remove the retry, use strict sandbox mode. Run `/sandbox` in the session and find it in the **Overrides** tab. Even so, the sandbox isn't a security boundary; a container or virtual machine is how you limit what Claude Code itself can reach.